Some Claude Platform functionality can be used before it has joined the standard API, namely experimental features and new model capabilities. Suppose a developer wants the Messages API to summarize a long conversation automatically through threshold compaction, which is still in beta: the request has to carry `compact-2026-01-12`. Values of that kind, which open early access, are called beta headers.